Page margins in the `docx` JavaScript library are set through `properties.page.margin` on an entry of the document's `sections` array, with values for `top`, `right`, `bottom` and `left`. A value of 1440 equals 1 inch, which the docx-js.md tutorial in Anthropic's Resume Generator demo calls the standard margin.

```javascript
sections: [{
  properties: { page: { margin: { top: 1440, right: 1440, bottom: 1440, left: 1440 } } },
  children: [/* content */]
}]
```